Growth Outlook occupies pages 20-22 of the initiating-coverage skill's report template in Anthropic's anthropics/financial-services repository. It lists short-term growth drivers (1-2 years) separately from medium-term growth drivers (3-5 years). Each major driver is then analyzed under four headings: Current State, Opportunity, Timeline & Milestones, and Risks & Challenges.